**Worked Example: Completing a Form and Stamping It as a Draft**

An office manager has a PDF form saved in her working directory. She wants to fill it in, label it as a draft and keep a copy. She uses the PDF Viewer plugin from Anthropic's anthropics/knowledge-work-plugins repository.

*Setup.* Her laptop has a recent Node.js release that meets the plugin's requirement of Node.js >= 18. The plugin's README also lists internet access as a requirement for remote PDFs, such as papers from arXiv, but her form is a local file. She has no API key to enter and no remote service to connect, because the plugin works through a local MCP (Model Context Protocol) server, `@modelcontextprotocol/server-pdf`. It runs on her machine via `npx` and starts automatically when the plugin loads.

*Filling the fields.* She runs the plugin's slash command for forms:

```
/pdf-viewer:fill-form
```

The command fills PDF form fields interactively. She is guided through the form one field at a time, and a live preview shows the document as the entries go in.

*Labeling the copy.* The form is not final, so she has it stamped DRAFT. The plugin's stamps are labels placed on the PDF, and DRAFT is one of the three examples its README names, alongside APPROVED and CONFIDENTIAL. Had she wanted different wording, any custom label would have been possible.

*Exporting.* To finish, she downloads the annotated PDF from the viewer toolbar, which is how the plugin exports the marked-up file.